**Troubleshooting: a turn ends with thinking and no text**

*Symptom.* In a long Claude API conversation that uses thinking and tools, the latest response contains thinking but no text for the user.

*Possible cause.* The context window holds the input and the output of the turn together. If the conversation reaches the window's limit while Claude is still writing its thinking block, the output can be cut off at that point, and the turn never reaches a text response. A new `user` turn after a finished tool use cycle makes Claude start a new thinking block, which needs room of its own.

*What is taking the space.* On models that strip previous thinking blocks (Opus models before Claude Opus 4.5, Sonnet models before Claude Sonnet 4.6, and Haiku models through Claude Haiku 4.5), earlier thinking tokens stop counting once the new user turn begins. That is the only relief. Tool definitions, messages, tool use blocks and tool results from earlier turns all still count, and so does the thinking in the current `assistant` turn.

On models that keep previous thinking blocks, such as Claude Opus 4.5, Claude Sonnet 4.6 and Claude Haiku 5.5, the thinking from the completed cycle also remains in context unless it is cleared.

*Remedies.*

1. On a model that keeps prior thinking, remove old blocks with thinking block clearing, one of the context editing strategies.
2. Reduce what the tools themselves cost. Definitions occupy the window, and the tool search tool lowers that load by deferring them.
3. Check the `usage` field of each response to see what the request consumed.